**Getting the team's rubric instead of an improvised one**

Mei leads quality review for teaching notebooks, and she wants her agent to grade against the written rubric and validation script instead of criteria it makes up.

Repository skills in Claude Managed Agents (beta `managed-agents-2026-04-01`) fit this need on Anthropic-hosted `anthropic_cloud` environments. A skill is a directory under `.claude/skills/` in a mounted GitHub repository, holding a `SKILL.md` of instructions plus any reference files and scripts. When a request triggers a skill, the turn's first call to the built-in `read` tool opens `SKILL.md`, and the agent follows it.

The `cookbook-audit` skill in `anthropics/claude-cookbooks`, run with `claude-sonnet-5-5`, shows the order. The `read` calls open `SKILL.md` first, then the files the skill ships (`style_guide.md` and `validate_notebook.py`), then the repository files the work touches. The agent runs the script and scores against the rubric.